How do you know that a self-hosted Claude Managed Agents server has dynamic workflows (beta) switched off? Attempt to create an agent whose multiagent configuration asks for them:

```json
{ "type": "multiagent_20261001", "workflows": { "type": "enabled" } }
```

A `400` error containing `this server runs no workflows` confirms the shutoff. The setting that produces this state doesn't belong in `.env`. It goes in the YAML settings file and has to be applied afterward:

```yaml
workflows:
  enabled: false
```